# Decision guide: what a multi-model router sends for "thinking off"

Suppose an application routes Claude API requests to several models and has one switch labeled "thinking off". No single `thinking` value serves all of them, so the router branches on the target.

| Target model | `thinking: {type: "disabled"}` | What to send |
|---|---|---|
| Claude Opus 4.8, Claude Opus 4.7 | Accepted | `{type: "disabled"}` |
| Claude Fable 5/5.1/5.2 | 400 | No `thinking` parameter at all |
| Claude Opus 5.6, Claude Sonnet 5.6, Claude Opus 5.5 | 400 `"thinking.type.disabled" is not supported for this model` | No `thinking`; steer depth with `output_config.effort` (default `medium`) |
| Claude Sonnet 5.5 | 400 `To turn thinking off on this model, send "thinking": {"type": "between_tools"} ...` | `{type: "between_tools"}`, or thinking on at a lower effort |

**Should the router choose `between_tools`?** Only when the model is Claude Sonnet 5.5 and effort is `high` or below, with no other `thinking` field and no per-message effort change. Any other model rejects the value with a 400, and so does effort `xhigh` or `max`. In those cases, omit `thinking`.

**Is `budget_tokens` a substitute?** Not on Claude Opus 5.6, Claude Sonnet 5.6, Claude Opus 5.5, Claude Opus 5, Claude Fable 5/5.1/5.2, Claude Opus 4.8 or Claude Opus 4.7, where it draws a 400 and `thinking: {type: "adaptive"}` is the replacement. On the first three, the error is the same `"thinking.type.disabled"` message shown in the table. Older models still take `budget_tokens`, provided that it is smaller than `max_tokens`; an equal or larger value is a 400.